**Q: Which setting moves the API of a self-hosted Claude Managed Agents server to another port? Something else on my box already uses 8400.**

Set `server.addr`. That single setting controls both the address and the port on which the server accepts API requests. If you leave it alone, the server binds `127.0.0.1:8400`. That is a loopback address, so only programs on the same machine can send it requests.

Since the setting covers both parts, decide on the address when you change the port. Keeping `127.0.0.1` with a new port resolves your conflict and keeps the API local. The server's console, a webpage, uses the same address and port as the API, so it moves along with it.